# Questions and answers: cancelling a gifted Claude plan and moving to Free

**If I cancel a paid Claude plan that I received as a gift, do I lose it right away?**
No. A cancelled gifted plan stays yours until the gift's end date. After that date, your account moves to the Free plan.

**I cancelled, then resubscribed before the gift ran out. Does that undo everything?**
Not entirely. The gift ends on the same date regardless, and the paid plan you had before the gift won't restart.

**I bought usage credits while I was on Pro, Max, or Ultra. Will cancelling refund them?**
Cancelling brings no refund for purchased usage credits. Your balance isn't removed from the account, but usage credits work only with an active paid plan, so you can't spend them on the Free plan.

**Can I still open Personal Finance in Claude after the paid plan is over?**
Personal Finance can't be opened once your paid plan ends.

**Do my banks get disconnected from Personal Finance automatically at that point?**
They don't. Linked banks remain linked until you unlink them yourself. Anyone who doesn't intend to come back to a paid plan should unlink their banks before the plan ends, which for a cancelled gifted plan means before the gift's end date.